**Q: My matching script outputs true/false per customer for Anthropic's ZDR list. Should I save anything else, and do the customers need to sign up somewhere?**

Save three things for each customer ("end customer"): the eligibility list version's ID (it starts with `elst_`), the date and the result. You need the ID later to mark each eligible end customer.

A `true` from your script doesn't turn on zero data retention (ZDR). To offer ZDR on Claude to a matched end customer, you also mark them as eligible, after creating their user profile, and separate their traffic from that of end customers who aren't eligible. Those steps are yours. When eligibility comes from the list, end customers don't have to do anything.